Grace, a technical writer, installed a Claude Code add-on and raised one of its numeric settings to a much larger value. Since then the add-on hasn't run at all.

The add-on is a mod, and its plugin declares the options it accepts as `userConfig` fields in `plugin.json`. The line reporting the failure starts with the mod's name and continues:

```text
hooks module did not load: options do not fit plugin.json userConfig:
```

A reason follows. This error means an option fails validation against its `userConfig` field, such as a number above the field's `max`, or that a required field has no value.

Grace needs to set or change the value. The end of the line names the `pluginConfigs` entry in `settings.json`, so she edits that entry and brings her number back within the maximum.